**Q: I'm new to the Claude Agent SDK cookbook. I assumed the chief of staff agent's sample hiring_decision.md just ends by approving all three engineer hires at once. Does it?**

It doesn't. The sample report for the fictional TechStart Inc recommends proceeding with a staggered approach and milestone gates, meaning checkpoints attached to each hire. It lists must-have conditions, such as keeping a minimum $8M cash balance, and lays out four phases: preparation, then one hire per phase. The first hire's gate is validating that 15% month-over-month revenue growth continues, the second's is Engineer #1 being fully productive, and the third's is revenue above $550K/month.

Success metrics come in two sets: financial ones reviewed monthly, such as net burn rate, and engineering ones reviewed bi-weekly, such as feature delivery. The figures in this claude-cookbooks example are sample data.